**Our gateway alias `my-proxy-model` is intentional. How do I tell Claude Code which model it really is? Can I just map it to `opus`?**

Use the `modelOverrides` setting, but not with `opus`. The key must be an Anthropic model ID, not a family alias, and your custom ID goes in as the value. Add this to your Claude Code settings file:

```json
{
  "modelOverrides": {
    "claude-opus-4-6": "my-proxy-model"
  }
}
```

Note the direction: the Anthropic ID is on the left and the LLM gateway alias is on the right. With the entry in place, Claude Code treats `my-proxy-model` as `claude-opus-4-6` and stops writing the `[claude-code:unrecognized_model]` line, the notice it emits for model IDs it doesn't recognize.